**Managing Claude Tag routines in a Slack channel**

A routine in Claude Tag is standing work that Claude carries out for a Slack channel, such as a scheduled job, a channel watch or a pull request subscription. Management of a channel's routines is open to anyone in that channel. Any member can list the routines, reschedule them, pause or stop them, and replace one by stopping it and setting up a new one. The person who originally created the routine doesn't have to be the one making the change.